How much prompt writing does a reef-aquarium care assistant need before its long-term notes stay useful? The developer wants water readings and livestock saved, and small talk left out. The assistant runs `claude-opus-5-6` on the Claude API with the memory tool, which stores files under `/memories` across conversations. Two kinds of prompt guidance are available, and neither is required.

The first narrows what gets written, following the pattern "Only write down information relevant to \<topic> in your memory system." Here it becomes:

```text
Only write down information relevant to the user's aquarium in your memory system.
```

The second reinforces tidiness. It can wait, because the memory tool's description already instructs Claude to keep the directory organized. A reminder about tidy files belongs in the prompt only if cluttered files show up anyway.